**Field reference: citation objects in Claude API responses**

When a Messages API request enables citations on its documents, each supported claim comes back with one or more citation objects. A citation object identifies a document and a span inside it.

**Fields shared by all types**

- `type` names the kind of location.
- `cited_text` is the passage taken from the document. It does not count toward output tokens.
- `document_index` says which document is meant, and the first document is 0.
- `document_title` gives that document's title.

**Fields that depend on the document**

| Document sent | `type` | Start field | End field | First value |
| --- | --- | --- | --- | --- |
| Plain text | `char_location` | `start_char_index` | `end_char_index` | 0 |
| PDF | `page_location` | `start_page_number` | `end_page_number` | 1 |
| Custom content | `content_block_location` | `start_block_index` | `end_block_index` | 0 |

Custom content documents are the ones whose `source` is a developer-supplied list of content blocks, so their citations count blocks. All three types can occur in the same response when the request contains different kinds of documents. A parser should therefore read `type` on every citation before it looks for the start and end fields.

**How the end value works**

In each type the end is exclusive: the span stops just before it. A passage found on page 5 of a PDF is reported with `start_page_number` 5 and `end_page_number` 6, and page 6 is not part of it. In the plain text "The grass is green. The sky is blue.", one citation can cover characters 0 to 20 and the next can cover 20 to 36. The value 20 ends the first span and starts the second, and the spans don't overlap.